An application that moves off the Claude API to a cloud platform may still need its pre-send token estimates for every model it calls. Two destinations that keep the same model coverage for token counting, the feature that supplies those estimates for Messages API requests, are Microsoft Foundry and Claude Platform on AWS. All models are supported on both of them, exactly as they are on the Claude API.